Parallel execution of a round's workers comes from sending all of their launches in a single message, with none of them placed in the background. Judges and workers use whatever model the Claude Code session itself is running, because the Agent tool calls leave out the `model` argument. Both instructions, along with the ban on background subagents, are among the rules that hold throughout a run of the siege skill in the math-proof plugin.